# Onboarding memo: image rules for our chart-parsing service on the Claude Messages API

Welcome to the team. Our service asks Claude for bounding boxes of chart elements, so these rules govern every image we send.

**We resize charts before upload.** Sending a file that already matches what Claude processes is the most dependable way to get usable coordinates, since nothing has to be converted afterward.

**We also mark each chart.** Its image block carries this optional field, which makes the API reject the request if the chart would be resized. It catches the day our sizing step goes wrong.

```json
"transformations": { "oversized_image": "error" }
```

**We mark selectively.** The API tests each image block against that block's own setting and no other. A request can hold a chart set to `"error"` beside a brand logo left on automatic downsizing, and shrinking the logo causes no rejection.

**The mark blocks resizing and nothing more.** Format conversion and orientation correction still happen to a marked chart. So does padding, which adds blank pixels and never discards content.

**The mark grants no extra room.** An image longer than 8,000 px on its longest side is rejected under a separate hard limit, and requests with many images face a stricter per-image limit. Neither value of `oversized_image` gets an image past those.

**PDF reports are different.** The API rasterizes PDF pages on the server at dimensions we cannot choose, and the `document` block does not accept `transformations`. An image block nested inside a document's content does accept the field, like any other image block. For coordinates on a PDF page, we rasterize the page ourselves and treat it as a chart image.